Adaeze runs engineering for a small podcast studio that records remote interviews through its own video app on Linux. The app already captures the audio of each session. Her editors now want the spoken words as text, and she wonders whether a basic approach is enough for that job.

Her case matches the Linux transcription example in the Video SDK skill of the Zoom plugin, a partner-built Claude plugin in Anthropic's knowledge-work-plugins GitHub repository. The example says: "Use this pattern when you need a simple speech-to-text pipeline on top of captured session audio." Adaeze has captured session audio and needs text from it, so the recommendation applies.

The pattern itself is short. Her team captures raw audio per user where that is supported, feeds it to ASR (automatic speech recognition), and can optionally post the results back via chat or an external UI.